**How can I tell that an agent wrote a memory version, and trace it back to the call?**

Check `created_by`. In a List Memory Versions response from the Claude API (beta) on Amazon Bedrock, a write that an agent made through a memory tool has `type: "session_actor"`:

```json
"created_by": {
  "session_id": "sesn_011CZkZAtmR3yMPDzynEDxu7",
  "session_thread_id": "sthr_011CZkZVWa6oJjw1rgXZpnBt",
  "tool_use_id": "sevt_011CZkZHLu7fYzm1hXNPeRjv",
  "type": "session_actor"
}
```

`session_id` (`sesn_...`) identifies the session. `session_thread_id` (`sthr_...`) identifies the thread whose agent made the call. `tool_use_id` (`sevt_...`) is the `id` of that call's `agent.tool_use` event. The endpoint accepts query parameters with the same three names for filtering. Redacting a version does not change `created_by`.